`results.jsonl`, `summary.json` and `traces/` appear in every variant directory of an eval hill-climbing layout for a Claude-powered app. A variant is one version of the app that was run against the eval: `baseline/` for the starting point, then `v1/`, `v2/` and onward. `results.jsonl` has one JSON object per (case, rep) pair, where a rep is one repeat run of a case. `summary.json` is the per-variant header, and `traces/` holds the transcripts.

```
baseline/
  results.jsonl
  summary.json
  traces/<id>_rep<k>.json
```